**Status**, **Switch account**, and **Sign out** are entries you reach by typing `/` in the prompt box of the Claude Code extension for VS Code. **Status** tells you which account you're signed in to. **Switch account** opens the sign-in screen so you can sign in with another account. **Sign out** logs you out of your Anthropic account, and you also lose saved MCP server logins and plugin secrets. On a third-party provider, **Sign out** is absent, and in most cases **Switch account** is too.